Elena manages budgets for a Claude Enterprise organization. She has group identifiers from the spend-limits API in one sheet and wants connector activity per team beside them, without maintaining a hand-made mapping table.

Get Connector Usage can supply a matching key. Its `rbac_group_id` field is a tagged identifier for an RBAC group, in the form `rbac_group_...`, spelled the same way as in the spend-limits API. Rows include it only when the request grouped by that dimension:

```bash
curl -g 'https://api.anthropic.com/v1/organizations/analytics/connectors?group_by[]=rbac_group_id' \
    -H 'anthropic-version: 2026-10-21' \
    -H "Authorization: Bearer $ANTHROPIC_API_KEY"
```

The API key needs the `read:analytics` scope. Elena joins the two sheets directly on `rbac_group_id`. If the column is absent in a later export, the first thing to check is whether `group_by[]=rbac_group_id` was sent. The same tagged id also works in `filter[]=rbac_group_id:{id}` to scope results to one group.